**Letting a request succeed without its invalid thinking**

After a conversation with Claude Sonnet 5.6 gets a 400 error because `system`, `tools`, or an earlier message changed ahead of a thinking block (a failed prefix check), later requests can recover. The Claude API can discard the invalid blocks and complete the request. There's no charge for the discarded blocks themselves, though dropping them can raise costs, so this shouldn't be applied to all conversations to hide errors. Send the beta header `thinking-binding-controls-2026-08-01` and choose `"drop_block"`:

```json
{
  "thinking": {
    "type": "adaptive",
    "block_binding": {"prefix_mismatch_behavior": "drop_block"}
  }
}
```